When a library ships a new version with a different default, an eval case written against the old behavior may keep an answer that no longer holds. Someone auditing a Claude application's eval who spots this should say which case is affected and why. "Case 14's expected answer looks stale - the library changed its default in v3" does both, so the eval's author can act on it. The underlying problem is a stale expected answer.